Hoping to get around a low ceiling, a film school piloting a subtitle generator asks its finance manager to lift the limit from the Claude Console. She can't. The generator charges usage to the school through Linked billing, part of the Claude Platform OAuth beta, and the app isn't live yet.

The rules for the spend cap, the most an app can bill a customer per month, apply equally to the person who linked and to the customer's Admin and Billing members. While the app is in testing, in review, or not approved, none of them can remove the cap or set it higher than $50 USD.

Launch doesn't clear it either. A cap saved during testing remains after the app goes live, until the school raises or removes it, so the developer should tell the manager when that becomes possible.